**Q: As I recall, Anthropic's clinical-trial-protocol skill uses P < 0.10 rather than 0.05 when checking whether a treatment effect differs between subgroups. Correct?**

Correct. The skill (anthropics/healthcare repository) tests subgroup differences with an interaction term in a regression model:

```
Outcome = Treatment + Subgroup + Treatment×Subgroup + [Covariates]
```

The p-value for the `Treatment×Subgroup` term indicates whether the treatment effect differs between subgroups. P < 0.10 is considered suggestive of an interaction. The skill chooses this more lenient level over 0.05 because interaction tests have low power. When an interaction p-value falls below 0.10, the protocol calls for describing the difference and noting that the finding is exploratory.